Pointing the Python Claude Code SDK (the library that later became the Claude Agent SDK) at a working directory that does not exist has produced an explicit error since version 0.0.16, which added that check on the cwd. Version 0.0.16 also widened the accepted input beyond plain strings, so that Message input could be passed to the `query()` function.